**How do I pull the event history of a Managed Agents session on Bedrock?**

*I have a Claude Managed Agents session running through Amazon Bedrock and want everything that happened in it. Which endpoint do I call?*

Call List Events, a beta endpoint, with a GET request and put the session's ID in the path:

```
GET /anthropic/v1/sessions/{session_id}/events
```

The `session_id` path parameter identifies the session whose events you want. In the response, the `data` field holds an array of that session's events, ordered by their `processed_at` timestamp. Each item carries a `type` field, such as `user.message` or `agent.tool_use`, that tells you what kind of event it is. Note the `/anthropic` prefix at the start of the Bedrock path.